# Handover notes for the new owner of our Claude sign-in app

You are taking over the live OAuth app behind our "sign in with Claude" button. It is managed in the Claude Console, and the service is in beta, so behavior can change.

**Edits are not drafts.** A new name, logo, or homepage saves at once and sends the live app back to Anthropic for review. People can usually keep signing in while that runs, but they see our homepage's hostname where the app's name and logo normally appear. If Anthropic declines the change, or 14 days pass without approval, only test users can sign in. Making another change doesn't restart that 14-day count.

**New redirect URIs.** A redirect URI is where the browser lands after sign-in. We registered every one we needed, and fixed the homepage hostname, before publishing. One added now has to be on a proven domain and starts a review, unless the domain rules exempt it.

**Reading the status.** A submitted app shows **In review** unless Anthropic approves it immediately, and test users can sign in throughout. **Active** means any Claude user can sign in. **Not approved** means test users only, and asking for another review goes through Anthropic support. The result is usually emailed to whoever published the app, so check with that person if you see nothing.

**If you ever publish an app yourself.** Work from the organization's default workspace, since the Console can't send a review from any other. Save every tab, because unsaved changes block publishing. For a confidential client, the type whose back end authenticates the app, set up client authentication beforehand.